Automatic prompt caching (a top-level `cache_control` field) and explicit cache breakpoints (`cache_control` on individual content blocks) can appear in the same Claude Messages API request. A request has 4 breakpoint slots, and the automatic breakpoint occupies one of them. When 4 explicit block-level breakpoints are already present, nothing remains for the automatic one, and the API responds with a 400 error.